`sign_out`, the beta Admin API request at `POST /v1/organizations/users/{user_id}/sign_out`, is sent again after 5 minutes in two lost-device situations in Claude Enterprise. In one, the audit log export or the Activity Feed shows a sign-in that happened after the first request. In the other, the person was signing in to an app such as Claude Code. An administrator who can't send the request relies on the **Sign out everywhere** action in claude.ai organization settings instead. Tell the member beforehand, since the repeat also ends any session that they have started in the meantime.